The hygiene check in the replay evaluation of Anthropic's On-Call Kit (`eval/replay.md`) adds two boxes to every graded diagnosis. The first is the fresh-reader test: would a reader who missed everything have to ask "wait, what's X?" about any noun? Bare deltas, definite articles with no in-message referent and chart-pattern names all fail. The second is that links resolve: every claim's evidence link opens to the thing it claims. A ✅-correct diagnosis that fails hygiene is recorded as ⚠️, with the failing sentence quoted, because hygiene failures are playbook bugs too.